**Can Claude see HTTP status codes while it drives my browser? A search page sits loading forever and I suspect a backend call.**

It can, through `read_network`, an optional member of the Claude API's browser use tool (`browser_toolset_20260801`). It's off by default; turn it on with `"configs": {"read_network": {"enabled": true}}` if your executor implements it and the task needs it. Your executor returns text with one line per request: method, URL, status, MIME type, and timing. A failed call behind the spinner shows up there, with no need for repeated screenshots. Those lines are page-controlled, and request URLs often hold tokens, so redact credential-like values you don't want in Claude's context and cut very long entries short.